**Where do I actually switch on fast mode for my whole company in Claude Code?**

That depends on which Anthropic product your organization uses. Fast mode is the Claude Code option that makes supported models respond faster at a higher cost per token, and it has two admin locations:

- **Console (API customers):** an admin enables it at **Capabilities > Claude Code**.
- **Claude AI (Team and Enterprise plans):** an Owner enables it at **Organization settings > Claude Code**, found at claude.ai/admin-settings/claude-code.

Team and Enterprise organizations start with fast mode disabled, so members can't use it until an Owner has made that change. While fast mode isn't enabled for an organization, trying to turn it on with `/fast` shows "Fast mode has been disabled by your organization."